**Q: Checking my understanding: on a below-level ELA worksheet from `k12-lesson-differentiation`, the supports taper off as the tasks go on?**

That's right. Rule R7, "Within-level progressive scaffolding," in the ELA reference of Anthropic's skill sequences every tier's tasks with progressive cognitive demand instead of uniform difficulty. For the below-level tier, it sets a fade in embedded scaffolds, the supports printed on a task:

| Task | Embedded scaffolds | Pattern |
|---|:-:|---|
| Task 1 | Up to 2 | Scaffolded |
| Task 2 | Up to 1 | Guided |
| Task 3+ | 0 embedded | Independent |
| Exit ticket | 0–1 | Mastery check |

The goal is a true fade (2 → 1 → 0), not the same scaffold density on every task.